**Tracing where an answer came from**

A support lead asks Jonas how Claude knew about two open tickets. His transcript viewer prints only text and shows no lookup.

The Claude Compliance API's Get chat messages endpoint returns tool activity as blocks in a message's `content`. In its example response, a single assistant message holds a `tool_use` block, the matching `tool_result` block and the final `text` block. Abridged:

```json
[
  {"type": "tool_use", "id": "toolu_01Abc", "name": "search_tickets",
   "input": "{\"query\":\"dashboard\",\"status\":\"open\"}",
   "integration_name": "Example Integration",
   "mcp_server_url": "https://mcp.example.com"},
  {"type": "tool_result", "tool_use_id": "toolu_01Abc",
   "name": "search_tickets", "is_error": false},
  {"type": "text",
   "text": "There are two open tickets: one about slow loading and one about a missing export button."}
]
```

Jonas pairs a result with its call by matching `tool_use_id` to the `tool_use` block's `id`. The `input` is a JSON-encoded string, shortened beyond 10000 characters by default with `truncated` set. `integration_name` and `mcp_server_url` name the integration and MCP server that provide the tool, when applicable.